A podcast service writes show notes from transcripts, and its founder needs a cost forecast before replacing Claude Opus 5 with Claude Fable 5.2. Each request sends a long cached style guide, a fresh transcript, and gets a page of notes back.

The three kinds of tokens move differently. All prices are in USD per million tokens:

| Tokens | Claude Fable 5.2 | Claude Opus 5 |
|---|---|---|
| Input | $8 | $5 |
| Output | $40 | $25 |
| Prompt cache reads | $0.20 | $0.50 |
| Input, fast mode | $16 | $10 |
| Output, fast mode | $80 | $50 |

Transcripts and notes cost more on `claude-fable-5-2`, while reading the style guide from the prompt cache costs less. Cache read prices differ by model, so the forecast needs each model's own figure. If the founder turns on fast mode (`speed: "fast"`), the last two rows apply. Claude Mythos 5.2 in fast mode on the Claude API also costs $16 for input and $80 for output.